**`disallowed_tools=["Bash", "Agent", "WebSearch", "WebFetch"]`**

This `ClaudeAgentOptions` setting confines a Python Claude Agent SDK agent to GitHub MCP (Model Context Protocol) tools in the Claude Cookbook notebook "The observability agent" (September 12, 2025). `Agent` is the subagent tool, which was called `Task` before claude-agent-sdk 0.2. If the setting is omitted, Bash stays available and the agent could run the `gh` CLI in place of MCP, even with `allowed_tools=["mcp__github"]`.

```python
ClaudeAgentOptions(
    model="claude-opus-5-5",
    mcp_servers=github_mcp,  # dict defining the GitHub MCP server under "github"
    allowed_tools=["mcp__github"],
    disallowed_tools=["Bash", "Agent", "WebSearch", "WebFetch"],
)
```